Who is using Claude, what does it cost, and how is it paying off? Leaders want answers to these three questions, according to Anthropic, which also states that Claude adoption in Microsoft Foundry is "moving from pilots to production across entire organizations." Both statements appear in Anthropic's listing for a technical session meant to answer all three questions, the November 12, 2026 webinar "Claude in Microsoft Foundry: control the cost, prove the value."